An AWS key policy that lists workspaces can admit one Claude API workspace and refuse another. Key validation tests no more than one workspace, so a customer-managed encryption key (CMEK) can pass while some workspaces are still refused. For that reason, `status` `success` from `POST /v1/organizations/external_keys/{external_key_id}/validate` means each workspace using the key needs its own check. The other value, `failure`, splits by its `error` message: if it tells you to try again, do as it says and repeat the validation; otherwise find the fix through CMEK troubleshooting.